Picsart Media Studio, a video and image plugin in the Claude marketplace, lists tools whose names carry the prefix `picsart_media_`. Six of the listed tools have "apply" right after that prefix:

```
picsart_media_apply_effect
picsart_media_apply_gradient
picsart_media_apply_look
picsart_media_apply_motion_preset
picsart_media_apply_scene_template
picsart_media_apply_text_animation
```

These names appear under the "Tools" heading of the plugin's listing on claude.com.